**ES256 ID tokens from Sign in with Claude in `openid-client` v5 and NextAuth.js v4**

*Two apps, one on `openid-client` v5 and one on NextAuth.js v4. Both expect RS256. Which option makes them accept Claude's tokens?*

Both use the same setting: `id_token_signed_response_alg`, with the value `ES256`. Only its location differs.

| Library | Where `id_token_signed_response_alg` goes |
| --- | --- |
| `openid-client` v5 | The client's metadata |
| NextAuth.js v4 | The provider's `client` option |

ES256 is the algorithm that Anthropic uses for Sign in with Claude ID tokens (a beta feature) until an app is switched to RS256 in the Claude Console. The library setting controls what the library accepts and has no effect on how Anthropic signs the tokens.